**Q: Where does mcp-builder send Claude for the SDK docs? I need the actual URLs.**

Anthropic's mcp-builder skill, in the anthropics/skills repository, lists documentation for each MCP (Model Context Protocol) SDK. For v2 of the TypeScript SDK, it says to load the README with WebFetch and names a full docs index:

```
https://raw.githubusercontent.com/modelcontextprotocol/typescript-sdk/main/README.md
https://ts.sdk.modelcontextprotocol.io/v2/llms.txt
```

For TypeScript v1 projects only, it gives the README on the `v1.x` branch:

```
https://raw.githubusercontent.com/modelcontextprotocol/typescript-sdk/v1.x/README.md
```

For the Python SDK, the README to load with WebFetch is:

```
https://raw.githubusercontent.com/modelcontextprotocol/python-sdk/main/README.md
```